**Q: Our SIEM was pulling Compliance API events from Claude for Government Web. It shows no errors since we moved to Claude Desktop, so can I leave the integration alone?**

No, and the lack of errors proves nothing. A SIEM or log tool left on the old address misses new events and may show no error at all.

Compliance API keys don't carry over from Claude for Government Web. Create a new key in the Claude for Government admin portal, then point your SIEM or log tool at the new address. Review the integration while you're there, because event types and request parameters also differ from the web app's. The new Compliance API doesn't include activity in the web app.